**Q: A session in `claude agents` is asking me something and shows numbered options. How do I pick one? And what about questions without options?**

Answer from the peek panel, which opens when you press `Space` on the row in Claude Code's agent view (research preview). For a question with predefined choices, the panel lists them by number. With the reply input empty, press a choice's number to fill it in, then press `Enter` to send it. You can also ignore the list and type your own answer.

When the question has no predefined choices, type your answer. If the empty input shows a suggested reply, press `Tab` to fill it in, and edit it before sending.